"Handle events idempotently" is one of six best practices in the Zoom plugin's guide "Meeting Details with Event Subscription", a partner-built file in anthropics/knowledge-work-plugins. Idempotent handling means that processing the same event again has no further effect beyond the first time. The guide's reason for the advice is that Zoom webhooks may be delivered multiple times.